# Decision guide: which early Anthropic C# SDK version has what a project needs?

Teams pinned to a late-2025 version of the Anthropic C# SDK, the C# library for the Claude API, can use this guide to find the release that added a given capability.

**Does the project target .NET Standard 2.0?** Support for it arrived in 10.4.0, released on 2025-11-25.

**Does it call Claude Opus 4.5?** Version 10.3.0 (2025-11-24) added that model, together with Effort, advanced tool use features, Autocompaction and Computer Use v5.

**Does it connect through Foundry?** The SDK gained its Foundry client in 10.1.0 on 2025-11-18.

**Does it need structured outputs?** Version 10.0.1, also dated 2025-11-18, added support for the feature, which was a beta in that release.

**Does it use the text editor, web fetch or code execution tools?** Version 0.1.0 (2025-10-27) added support for `text_editor_20250728`, `web_fetch_20250910` and `code-execution-2025-08-26`. Search Result Content Blocks and Documents in tool results came in that release as well.

When several answers are yes, the highest version among them is the minimum. Three examples show the rule:

| Requirements | Versions involved | Minimum |
|---|---|---|
| Foundry client and the structured outputs beta | 10.1.0, 10.0.1 | 10.1.0 |
| Computer Use v5 and `web_fetch_20250910` | 10.3.0, 0.1.0 | 10.3.0 |
| Claude Opus 4.5 in a .NET Standard 2.0 library | 10.3.0, 10.4.0 | 10.4.0 |